Two ID prefixes help when reading event logs from Claude Managed Agents (beta): `wrun_` marks a workflow run (an execution of a program the agent wrote) and `wrph_` marks one of its phases. A phase entry has a name and a nullable description:

```json
{ "id": "wrph_01Kd3b7c9", "name": "Reconcile the findings", "description": null }
```

Entries like this fill the `phases` array, next to the run's `name` and `description`, in the opening event, `workflow_run.created`. The closing event, which holds a `result` such as `{"type": "completed"}`, is `workflow_run.status_ended`.